When another participant asks to control the local camera, a Zoom Meeting SDK app decides whether to allow it. It grants the request with `pHandler->Approve()` or refuses it with `pHandler->Decline()`, where `pHandler` is an `ICameraControlRequestHandler*`. Such a request is marked `CameraControlRequestType_RequestControl`. The app also learns when the participant lets go of the camera, an event marked `CameraControlRequestType_GiveUpControl`. Both arrive in the same place, according to the Zoom plugin's `video-advanced.md` guide: the `onCameraControlRequestReceived` callback, overridden in a class derived from `IMeetingVideoCtrlEvent`. Its signature is:

```cpp
void onCameraControlRequestReceived(
    unsigned int userId,
    CameraControlRequestType requestType,
    ICameraControlRequestHandler* pHandler) override
```